**Which marketplace takedown programs does the ip-legal cease-desist skill name?**

The cease-desist skill in the ip-legal plugin of Anthropic's claude-for-legal repository names six programs for reporting marketplace infringement:

- Amazon Brand Registry handles trademark and copyright takedowns and counterfeit removal.
- Etsy IP Infringement reporting has trademark, copyright and patent forms.
- eBay VeRO is the Verified Rights Owner program.
- Alibaba IPP is the IP Protection Platform.
- TikTok Shop IP Protection covers TikTok Shop.
- Shopify offers DMCA / trademark reporting.

The skill presents these as a parallel track alongside a cease-and-desist letter when the accused conduct is on a marketplace.